# Troubleshooting Managed MCP Server Sign-In with Claude Desktop's main.log

Claude Desktop writes `main.log` to its logs directory. Three symptoms on a managed MCP server set to **Bring your own client** can be diagnosed from it.

## The server is missing after Omit resource parameter was turned On

Search for `managedMcpServers entry "<name>" dropped`, which is recorded with the reason. Claude Desktop doesn't load an entry that lacks any of these:

- **Client ID**
- **Scope** containing something other than `openid`, `profile`, `email`, `address`, `phone` and `offline_access`
- **Tenant ID**, or a single **Authorization server** entry, or **Authorization URL** plus **Token URL** with **Authorization server** empty

## The device may be ignoring Omit resource parameter

Use a device where the server isn't connected yet. Open **Plugins** in Claude Desktop and click **Add** beside the server under **From your organization**. Once sign-in opens in the system browser, the `opening authorize URL` line should record:

```text
resourceParameter: 'not sent: oauth.omitResource is true for this server'
```

A different value, or no `resourceParameter` at all, means that the device isn't applying the setting. Restart Claude Desktop so that it picks up the configuration update, and compare its version with the release that the configuration changelog lists for `omitResource`.

## The log names a rejected referrer host

The identity provider, the OAuth service that signs users in, finished sign-in from a host other than the one in its authorization URL. Copy the hostname from the log into the server's **Additional redirect referrer hosts** field. Separate multiple hostnames with spaces.